**I keep a local list of credentials. If a whole vault gets deleted, do I have to work out which credentials went with it?**

The webhooks tell you. Deleting a vault in Claude Managed Agents (beta) emits `vault.deleted` and also a `vault_credential.deleted` event for each credential underneath it. Archiving works the same way: `vault.archived` comes with one `vault_credential.archived` per credential. Those credential events also fire when a credential is archived or deleted directly, so one handler covers both routes. New resources appear as `vault.created` and `vault_credential.created`. An endpoint receives only the event types it subscribes to, so include the credential events. Treat both deleted events as final, since there is no object left to fetch.